**Q: Is there a way to hook ActiveCampaign up to Claude?**

Yes. ActiveCampaign is a connector listed in the Claude marketplace at claude.com/marketplace/plugins/activecampaign-connector, and the page has an "Add to Claude" button. The listing sums up its purpose in one line: "Create and send campaigns, build automations, automate reporting, and analyze performance." Those four jobs cover both producing marketing work, such as a campaign or an automation, and measuring it through reports and performance analysis. According to the listing, the connector works with the data in your own ActiveCampaign account.